**Q: When I install a Claude Code plugin, I still have to confirm on the details screen and then run `/reload-plugins`, right?**

Not since Claude Code 2.1.339. Typing the install command with a plugin name and marketplace now installs the plugin at user scope right away instead of opening the details screen:

```
/plugin install <name>@<marketplace>
```

Open sessions also load newly installed plugins on their own, instead of asking you or waiting for `/reload-plugins`.

One plugin-related step gained a confirmation in that release. Edits to a plugin loaded from a local marketplace folder ask first in default mode and in accept edits mode.